A procurement lead at a shipping company, Daniel, is choosing a Claude plan. His IT colleagues have one request: Claude inside Excel, PowerPoint, Word, and Outlook should stay away from files and messages that carry certain Microsoft tags. He needs to know which plan allows that and whom it affects.

The feature is sensitivity label blocking, which stops Claude for Excel, PowerPoint, Word, and Outlook from reading documents and email with Microsoft Purview sensitivity labels the organization has chosen. It is available on Enterprise plans. It applies when a member signs in to the add-in with an account in the Claude organization.

Other setups use different controls. Add-ins managed from the Enterprise Admin Console use document access policies on the console's Office Agents page. Connections through Amazon Bedrock, Google Cloud Vertex AI, Microsoft Foundry, an API key, or a gateway use `access_policies`.